**My repo has a `.mcp.json` full of servers. Can I dispatch sessions from Claude Code's agent view using only a specific set of MCP servers instead?**

Add `--strict-mcp-config` when you run `claude agents`. The flag skips the MCP servers configured in places such as `.mcp.json` and loads the ones you supply with `--mcp-config`, which takes a config file or a JSON string:

```bash
claude agents --strict-mcp-config --mcp-config ./servers.json
```

Agent view, a research preview feature for managing background sessions, passes these flags through to each session you dispatch from it. If a managed MCP file (`managed-mcp.json`) is in place, check what the flag does under that file before relying on it.